# Questions and Answers: After Your First Claude Motion Draft

Claude Motion is the Claude feature for short animations, available in beta on Team and Enterprise plans. These answers cover what happens once Claude has produced a first version.

**How do I change something?**
You have two options. Tell Claude in the chat what to fix, with a request such as "Slow down the second scene" or "Change the Q3 number to 18%." Or make the adjustment yourself, working on the animation directly in the editor.

**Will a small fix alter the parts I already like?**
No. Every Claude Motion animation is code, so one detail can be changed in isolation. Update a word, a number, or the timing, and the remainder stays the way it was.

**How do I get a video file?**
Click "Export," then choose MP4. That downloads the animation.

**Who can see my animation?**
At first, only you. Animations are private to their creator when they are made.

**How do I let a colleague see it?**
Open the animation and click "Share."

**What is the difference between Export and Share?**
"Export" is for downloading the animation, with MP4 as the format to choose. "Share" is for giving other people access to an animation that started out private.

**Do I have to save my work somewhere?**
Claude keeps every animation you create in the **Artifacts** tab, so that is the place to find an earlier one when you want to edit, export, or share it.